# Glossary for compaction and preserved thinking on Claude Platform

**Compaction block.** The summary that the API writes to replace older messages in a conversation.

**Kept turns.** The turns that follow the compaction block.

**Preserved thinking.** Models that have it check earlier thinking blocks against the conversation that produced them. The check accepts a summary written by the API, so thinking in kept turns can stay valid.

**Beta header.** A way to reach experimental features and new model capabilities before they become part of the standard API.

**`compact-2026-09-04`.** The beta header that compaction and preserved thinking requires. The feature works on select models only.

**Messages API.** The single API listed for the feature. Its status reads Beta on the Claude API, Claude Models on Google Cloud (Google managed), Microsoft Foundry (both hosted on Anthropic and hosted on Azure), Amazon Bedrock and Claude Platform on AWS.

**Claude Haiku 5.5.** The one Haiku model on the supported list. Along with Claude Opus 5.5 and Claude Sonnet 5.5, it is available for this feature on all of those platforms.

The terms come together in this Python SDK request to the Claude API, which asks Claude Haiku 5.5 for a summary and passes the header through `betas`:

```python
import anthropic

client = anthropic.Anthropic()

older_turns = [
    {"role": "user", "content": "List the stops for a weekend cycling route."},
    {"role": "assistant", "content": "Harbor, old mill, lakeside camp."},
]
summary = client.beta.messages.create(
    model="claude-haiku-5-5",
    max_tokens=16000,
    betas=["compact-2026-09-04"],
    thinking={"type": "adaptive"},
    messages=older_turns,
    compaction={"type": "summarize"},
)
if summary.stop_reason != "compaction":
    raise SystemExit(f"No summary: {summary.stop_reason}")
```

When `stop_reason` is `"compaction"`, `summary.content` goes into an assistant message placed in front of the kept turns.